On his laptop, a developer prototyping a recipe-scaling command-line tool in Java has surrounded each Claude call with hand-written timestamp prints. He would like a proper record of each call in his terminal without maintaining those lines.

OpenTelemetry tracing in the Anthropic Java SDK covers this. The SDK emits spans, which are timed records of operations, and a tracer provider configured with `LoggingSpanExporter` prints each one to the console.

```java
var tracerProvider = SdkTracerProvider.builder()
    .addSpanProcessor(SimpleSpanProcessor.create(LoggingSpanExporter.create()))
    .build();
OpenTelemetrySdk.builder()
    .setTracerProvider(tracerProvider)
    .setPropagators(ContextPropagators.create(W3CTraceContextPropagator.getInstance()))
    .buildAndRegisterGlobal();

var client = AnthropicOkHttpClient.fromEnv();
// ... make calls ...
tracerProvider.close();
```

The sequence has four steps. He builds the provider, registers it globally with `buildAndRegisterGlobal()`, creates the client with `AnthropicOkHttpClient.fromEnv()`, and calls `tracerProvider.close()` once the tool has finished its calls.